`low` effort with thinking enabled performs better on most tasks than disabled thinking at similar cost on Claude Opus 5. It also addresses two artifacts that occasionally appear in visible output when thinking is off: tool calls written as plain text, and internal XML tags. The primary mitigation for both is to leave thinking enabled and to use lower effort levels, in place of disabling thinking, as the control for token cost.